**Post-incident review (illustrative): a monthly Claude batch job with missing output**

*Setting.* A hypothetical team summarizes meeting transcripts with the Claude Message Batches API, which processes Messages API requests asynchronously. Their TypeScript job submits a batch on the first day of a month, and a separate collector reads the results on the last.

*First fault: collecting too late.* Batch results are available for 29 days after the batch is created. In a 31-day month the collector ran on day 31, outside that window. The fix was to collect as soon as processing finishes, by polling about once a minute until the status is `"ended"`:

```typescript
let batch;
while (true) {
  batch = await client.messages.batches.retrieve(messageBatch.id);
  if (batch.processing_status === "ended") break;
  await new Promise((resolve) => setTimeout(resolve, 60_000));
}
```

*Second fault: retrying everything unchanged.* The collector queued every non-successful request for another attempt, so malformed requests went out again as they were. The team now separates the cases for each `result` it reads:

```typescript
if (result.result.type === "errored") {
  const apiError = result.result.error.error;
  if (apiError.type === "invalid_request_error") {
    console.log(`[${result.custom_id}] fix before retrying`);
  } else {
    console.log(`[${result.custom_id}] server error, retry`);
  }
} else if (result.result.type === "expired") {
  console.log(`[${result.custom_id}] resubmit`);
}
```

An `"invalid_request_error"` at `result.result.error.error` signals a validation problem, which must be corrected first. Other error types count as server errors and are safe to retry. Requests whose result type is `"expired"` get resubmitted, whereas `"canceled"` only records that a request was canceled.